**Q: `StartRawRecording()` succeeded in my Zoom Meeting SDK Linux bot. How do I actually subscribe to the audio and video?**

Audio and video use different objects in the quick start of the Zoom plugin's `meeting-sdk/linux` skill. Audio goes through the raw audio helper, and video goes through a renderer:

```cpp
auto* audio_helper = GetAudioRawdataHelper();
audio_helper->subscribe(new MyAudioDelegate());

IZoomSDKRenderer* video_renderer;
createRenderer(&video_renderer, new MyVideoDelegate());
video_renderer->setRawDataResolution(ZoomSDKResolution_720P);
video_renderer->subscribe(user_id, RAW_DATA_TYPE_VIDEO);
```

For audio, the bot passes an audio delegate (`MyAudioDelegate` in the example) to `subscribe` on the helper returned by `GetAudioRawdataHelper()`. For video, `createRenderer` builds an `IZoomSDKRenderer` with a video delegate, the example sets the resolution to `ZoomSDKResolution_720P`, and `subscribe` takes a user ID along with `RAW_DATA_TYPE_VIDEO`. Both subscriptions follow the `StartRawRecording()` call.